The betas `compact-2026-09-04` (on-demand compaction) and `inline-tools-2026-09-15` (defining a tool inside a message) supply append-only forms for history shapes that otherwise lack one under preserved thinking. On a platform or model where the relevant beta is not available, those shapes again have no append-only form, so making the change edits the conversation that replayed `thinking` blocks are checked against. The approach that remains is to measure and decide, and to freeze and replay.